**My code reads Claude's response content straight away. Will migration change that?**

*We also have some fallback logic a former teammate wrote against a preview version, and I doubt it's current.*

Both get attention under refusal handling. `/claude-api migrate`, the subcommand of the `claude-api` skill in Claude Code that moves a project to a newer Claude model, inserts a check on the response's stop reason ahead of any code that reads the content. The value it tests for is:

```text
stop_reason: "refusal"
```

The check runs first, and content is read afterward. The skill also updates fallback code that was written against earlier preview shapes, which covers your teammate's logic.